**Which commercial rate takes precedence in Claude for Manufacturing**

So that nobody is asked for a rate already configured, Claude is instructed to look at the environment before asking, checking each variable by its name and never printing the value. Rates found this way are noted as "set in environment" and skipped, and the remaining ones get a single question each. The environment route, an `MFG_*` variable, takes precedence whenever it is set over the other route, a confirmed rate in the `## Plant rates` file at `rates_path`. This procedure is part of Step 10 of the Claude for Manufacturing `onboarding` skill.